A bulk import for an aquarium-care chatbot crashed halfway through, and the developer can't tell which species guides reached Claude before the process died. Re-sending the whole folder would mean uploading many of them twice.

Claude Platform's Files API, which stores uploads for use in Messages API requests, can report what it holds. In the TypeScript SDK, `client.files.list()` is iterated with `for await`, and each entry carries an ID, a filename and a size in bytes:

```typescript
import Anthropic from "@anthropic-ai/sdk";

const client = new Anthropic();

for await (const f of client.files.list()) {
  console.log(`${f.id}: ${f.filename} (${f.size_bytes} bytes)`);
}
```

Comparing that output with the local folder shows which guides are missing. Listing is a free file operation, so the check can run after every import. The call needs SDK 0.119.0 or later and no beta header. Amazon Bedrock and Google Vertex AI don't offer the Files API.